A restaurant booking bot must check table availability before it promises anything, so on Claude Opus 5 its developer made the lookup mandatory in the request. With the model changed to Claude Fable 5.2, that request is rejected with a 400 error. Loosening it from "this exact tool" to "any tool" gives the same result.

Both settings are forced tool choice. Claude Opus 5 accepts `tool_choice` values `any` and `tool`, and Claude Fable 5.2 rejects both. The replacement is `{type: "auto"}`, an explicit instruction to call the availability tool, and `strict: true` on the tool. JSON outputs are the other option.

One exception applies. In an organization with customer-managed encryption keys, Claude Fable 5.2 offers neither strict tool use nor JSON outputs. There the bot keeps `auto` and the instruction, and validates the tool input in its own code.